Few things stall a Claude Enterprise rollout faster than a decision that has no owner. To prevent that, Claude Academy advises holding off on all five rollout decisions, from Structure & Identity through Access, Governance, Spend and Visibility, until some groundwork is done. That groundwork has two parts in a set order: assign an owner to every decision, then complete the intake, a questionnaire that points out where the company needs to pay extra attention.